Claude Science can run large jobs where the user's data is. Claude can work on the user's lab machine or cluster, and it can run AlphaFold2, Boltz-2 and other models on the user's GPUs. Claude Science is a beta feature that adds scientific research tools to Claude, and it requires a Pro, Max, Ultra, Team or Enterprise plan.